**Making a queued Zoom command send exactly once**

A broadcast queued with `g_idle_add()` should run one time and clean up after itself. In the Linux Zoom Video SDK example from the partner-built Zoom plugin (Anthropic's knowledge-work-plugins repository), the queued function first fetches the channel with `getCmdChannel()` and broadcasts with `sendCommand(nullptr, ctx->cmd.c_str())` on the GLib main thread. It then ends like this:

```cpp
delete ctx;
return G_SOURCE_REMOVE;  // One-shot — do not repeat
```

Deleting `ctx` frees the heap-allocated context that carried the SDK pointer and command, and `G_SOURCE_REMOVE` stops the callback from running again. The function is named `sendCommandOnMainThread`.